**Q: Interactive terminal session, repo has a `.mcp.json`, yet Claude Code never asked me to approve its servers. I launch in `bypassPermissions` mode. Related?**

It can be. Claude Code normally asks for approval in interactive sessions before using project-scoped MCP (Model Context Protocol) servers, which are those defined in `.mcp.json`. It skips that prompt when two conditions hold together: you start the session in `bypassPermissions` mode, and `skipDangerousModePermissionPrompt` is set in your user settings or in managed settings. Check both places for that setting. If there is a server you want excluded regardless, list it in `disabledMcpjsonServers`, which blocks it in every permission mode.